**A lone backslash means the drive root in Git Bash**

Git Bash on Windows interprets a single backslash as the current drive's root, so a command such as `rm -rf "\\"` can target an entire drive there. Claude Code flags it whichever platform you run on. Any `rm` target made up only of backslashes is counted among the critical paths, the directories that Claude Code protects by checking `rm` and `rmdir` commands before they run.